**`~/.claude/settings.json` when Bash sandboxing is required**

The file `~/.claude/settings.json` is where sandbox fixes belong when an organization requires Bash sandboxing in Claude Code. Under that requirement, Claude Code can ignore changes saved in a project's `.claude` settings files, so a fix placed there may have no effect. Some settings are locked by managed settings. Those can't be fixed from the user's file, and an admin, the person who edits managed settings, has to change them.